**`memory_store_id` and `memory_version_id`**

These two strings are the path parameters of the Claude API's beta Retrieve a Memory Version endpoint. `memory_store_id` identifies the memory store that holds the version, and its value looks like `memstore_...`. `memory_version_id` identifies the version you want, meaning one recorded change in a memory's history, and its value looks like `memver_...`. Both go into the URL:

```
GET /v1/memory_stores/{memory_store_id}/memory_versions/{memory_version_id}
```